The same partial block can wipe a setting in one update and preserve it in another. Picture two agents in Claude Managed Agents (beta), each with an advisor, a model consulted for guidance. Both receive a `multiagent` block of type `multiagent_20261001` that says nothing about `advisor`. The agent that was already on `multiagent_20261001` still has its advisor afterward, because omissions there retain what is stored. The agent that was on `coordinator` ends up with the default, a disabled advisor, because a migration update replaces the entire block. Migration isn't possible on Amazon Bedrock, where `multiagent_20261001` is unavailable.